**How would I find out that Claude created something in one of my systems while prepping a meeting?**

Claude is told to report it without being asked. In Anthropic's Claude for Financial Advisors plugin, the /pre-meeting skill lists anything created or renamed in a connected system just before the closing set of offers, one short line per write, in the advisor's language. Usually it is the saved portfolio in the analytics platform. The skill's example reads: *"Along the way, in order to generate these materials, I created the Henderson Family — Pre-Meeting 2026-09-25 portfolio for you in [system]."* Name and location are given so you can find it later, because the plugin has no tool that deletes it. Only writes that actually happened are listed, and the line is a report, not a request for approval.